**`CLAUDE.local.md` in Claude Code**

`CLAUDE.local.md` sits in the project root and holds your private preferences for that one project. Claude Code loads it alongside `CLAUDE.md`, the file of project instructions. Two setup steps are left to you: create the file manually, then add it to `.gitignore` so git leaves it out of your commits.

```
CLAUDE.local.md
```

That line is the `.gitignore` entry.